**Q: Newbie here. I see a block type with "connector" in its name between two tool calls. It looks like ordinary words, so is it handled like `text`?**

That's `connector_text`, which holds the text that some Claude API responses have between tool calls. When you replay a turn from server-side fallback, the beta that retries a refused request on another model, it follows a different rule from `text`.

A `text` block is always kept. A `connector_text` block is left out if it comes before the last `fallback` block, which marks the final handover between models. This arises only after a refusal partway through a stream. When `connector_text` sits after the last `fallback` block, keep it like any other block there.